**CMEK when Claude comes through Google Cloud or AWS**

*Q: One of our teams uses Claude Models on Google Cloud (Anthropic managed), and another uses Claude Platform on AWS. Do both set up a customer-managed key the same way, and should I provision a bucket for the Google Cloud team first?*

Each offering has its own path for a customer-managed key (CMEK), the encryption key you hold yourself.

On Claude Models on Google Cloud (Anthropic managed), you don't need a bucket to use a key. Open the Claude Console from the Google Cloud console, then follow the steps for your own key when adding cloud resources. The required role there is `roles/claude.admin` instead of Organization Admin.

Claude Platform on AWS has a separate CMEK setup procedure, which that team should follow.